Procurement at a university library hasn't chosen a cloud yet, so the developer of its citation-tracing assistant needs options that won't narrow her model choices. The assistant uses the Messages API and relies on Claude carrying its reasoning across a long research chat.

She should look at where preserved thinking is listed for every supported model. Preserved thinking governs which earlier thinking blocks Claude can use when the app returns them. In the Messages API, five offerings list it for all nine models: the Claude API, Claude Models on Google Cloud (Anthropic managed), Claude Models on Google Cloud (Google managed), Amazon Bedrock (bedrock-runtime), and Microsoft Foundry (hosted on Anthropic). The nine are Claude Fable 5.2 and 5.1, Claude Mythos 5.2 and 5.1, Claude Opus 5.6 and 5.5, Claude Sonnet 5.6 and 5.5, and Claude Haiku 5.5. The remaining offerings list fewer.